**bedrock-runtime is listed separately from plain Amazon Bedrock. Does that mean a reduced model list for Claude's memory tool?**

The separate listing brings no reduction. Amazon Bedrock (bedrock-runtime) supports the memory tool on the same terms as Amazon Bedrock and Claude Platform on AWS: it is available through the Messages API, and all models can use it. The three AWS options share one support entry, and the feature is stable on each. The memory tool lets Claude save information in files under `/memories` and read it back in later conversations. It operates client-side, so your own application performs the file operations and keeps the data.